# Case study: supervising several Claude agents through one afternoon

Priya runs Claude Code 2.1.290 (October 5, 2026) with many sessions open, and her team uses Claude Tag, which brings Claude into Slack.

She starts in the agents view, the list of her sessions. Ctrl+F finds a session by name and Alt+↑/↓ jumps between groups, both added in 2.1.288 (October 2, 2026). She types part of a name and presses Enter, which opens the best name match, since that release stopped Enter from opening the top row for Ctrl+F search and the `n:` filter. She has rebound rename in keybindings.json, where the two new shortcuts can also be changed.

One session has been in auto mode for hours, and its conversation has outgrown what the client-side safety classifier can review. It is compacted and carries on. Before 2.1.288, every tool call would have prompted or failed.

A colleague's mod, a plugin that modifies deeper Claude Code behavior, shows her which agents are idle or waiting. It relies on 2.1.289 (October 3, 2026), which added those states to `$.agent.list()`, along with `agent.spawn` for teammates and one agent id across plugin hook events.

Meanwhile, a decision is posted in a Slack thread in another channel that Claude had only read. The update reaches her team's conversation, because the 2.1.288 release had Claude Tag follow such related threads.

The decision cancels the work in progress. A background agent's permission prompt is on screen, and since 2.1.290 it shows Ctrl+X Ctrl+K. She presses it, which stops all background agents.